**Grouping by `agent_id` in Get Cost By Dimension**

`agent_id` is a dimension of the Claude API's beta endpoint `GET /v1/organizations/analytics/cost` that names the Claude Managed Agents agent whose session incurred the usage. It has a value only when `agent_id` is in `group_by[]`, and it is null for any usage that took place outside a managed session.

```http
GET /v1/organizations/analytics/cost?starting_at=2026-09-01T00:00:00Z&group_by[]=agent_id
anthropic-beta: analytics-usage-cost-2026-08-24
```